# Where a Thinking Mistake Surfaces: Four Layers in a Java Claude API Call

Errors with thinking (Claude's reasoning before its answer) and effort show up at different moments. Sorting them by layer tells a Java developer where to look.

**Layer 1: the compiler.** Calling `.effort(...)` on `MessageCreateParams.Builder` does not build, because the method is absent. The setting belongs to `com.anthropic.models.messages.OutputConfig`:

```java
.outputConfig(OutputConfig.builder().effort(OutputConfig.Effort.MEDIUM).build())
```

**Layer 2: your own parameter checks.** On Claude models older than 4.6, `ThinkingConfigEnabled.builder().budgetTokens(N)` requires N to be at least 1024 and less than `maxTokens`. Both values are known before the request is sent, so code can compare them first.

**Layer 3: the API response.** `ThinkingConfigDisabled` is legal Java but may draw a 400. Claude Opus 5 refuses it with effort `XHIGH` or `MAX` and allows it at `HIGH` or lower. Claude Opus 5.5, Opus 5.6 and Sonnet 5.6 refuse it at any effort.

**Layer 4: response handling.** Each `ContentBlock` holds one variant, and `asThinking()` throws when that variant is not thinking. Guard it with `isThinking()`, or use the `Optional<T>` accessors, which skip the blocks that do not match:

```java
for (ContentBlock block : client.messages().create(params).content()) {
    block.thinking().ifPresent(t -> System.out.println("[thinking] " + t.thinking()));
    block.text().ifPresent(t -> System.out.println(t.text()));
}
```

This loop writes thinking under a label and the answer text on its own lines. The accessors also work with `.stream().flatMap(...)`.